**Question:** What does it take to have one Claude admin key cover all of our subsidiaries' organizations? We'd rather not juggle five secrets.

**Answer:** Two conditions apply, both to your parent organization: it must be enrolled in Centralized Management, and it must include a Claude Enterprise organization. When both hold, you can create a key that works across all organizations under the parent, on the API keys page of admin.claude.com.

The API settings page in claude.ai won't get you there, because an Enterprise Admin API key created in claude.ai is for that organization only. If your parent organization doesn't meet both conditions, create a key in each organization, which means five keys in your case.